**The `← for agents` footer hint**

`← for agents` is a hint in the footer of a regular `claude` session in Claude Code, shown for ten seconds after the session opens. It points to agent view, the research preview screen that `←` opens from an empty prompt. While background sessions wait on your input, the same spot counts them, such as `← 2 agents`, or `← 99+ agents` when more than 99 wait. The count refreshes about every ten seconds while the terminal is focused, and immediately when focus returns. Screen reader mode hides the hint and its counts.